The litigation-legal plugin maintains four things, according to the orientation given by its `/cold-start-interview` skill. They are a practice profile (risk calibration, privilege conventions, house style), a matter ledger named `_log.yaml`, per-matter files (chronology, hold notices, histories, privilege logs) and a work-product archive. What the plugin learns about the user during setup is written to a plain-text file that it reads from every time, and the orientation states, "Everything you answer can be changed later."